`idp_hint=claude` is the parameter that Claude adds to its authorization request when a person picks **Continue with Claude** while adding a connector. It asks your authorization server to skip its login form and sign the person in with Claude, a capability that is in beta. Act on it a single time for each of Claude's requests that you have saved in the browser session. That limit keeps the person from getting stuck in a redirect loop.